**Decision Guide: Which Tag Does a Claude API Cost Change Get?**

Every change listed in a report from the `/claude-api cost-optimize` workflow carries one of three status tags: *applied and measured*, *proposed* or *needs an eval*. An eval here means a test set that scores the application's output quality. Two questions separate the cases.

**Did the user approve measurement runs?** If the runs were approved and the change was applied and tested, tag it *applied and measured*. The entry then sets the expected cost per task beside the measured cost per task, and says whether the pass rate held. If the runs were not approved, the change is left as a proposal.

**Is this a tradeoff lever with no eval behind it?** Tradeoff levers, such as budgets, `effort` and model choice, exchange cost for intelligence. One that still lacks an eval is also left unapplied, and *needs an eval* is the tag for it.

A change left as a proposal is still informative. In either case it carries two things: the savings expected from it and the published quality cost.

**What unblocks a missing eval?** The cost workflow includes a minimal eval recipe. For something fuller, name `/claude-api build-eval` in the report's next-step section as the prerequisite.

**What happens after the eval exists?** Two routes open:

| Goal | Route |
|---|---|
| Test the levers already ranked | Measure the shortlist against the eval inside the cost-optimization workflow |
| Have a separate search run | Run `/claude-api hillclimb` with the goal "Cut cost per request" |

The hillclimb route conducts its own search.